Whether an acquisition target is public or private changes what appears at the top of its profile. A public company is listed with its ticker and exchange, and its market cap fills the enterprise value field; a private company has no ticker line and shows its latest valuation instead. Either way, readers also see the name, headquarters location, founding date, employees, ownership type (public, PE-backed, founder-led and so on) and a one-sentence Strategic Relevance line. These fields make up the Company Header of the Corp Dev tear sheet in the S&P Global tear-sheet skill.